Ingrid, an infrastructure lead at a travel company, has been messaging teammates one by one to ask which hosts their environments allow. She'd rather read those settings from a single source of data.

List Environments, the Claude API's beta endpoint `GET /v1/environments`, shows them in its sample response under each environment's `config`. That `config` has `"type": "cloud"` and contains a `networking` object. With the package settings omitted, it reads:

```json
{
  "networking": {
    "allow_mcp_servers": false,
    "allow_package_managers": true,
    "allowed_hosts": [
      "api.example.com"
    ],
    "type": "limited"
  },
  "type": "cloud"
}
```

In this example the networking type is `"limited"`, `allow_mcp_servers` is false, `allow_package_managers` is true, and `allowed_hosts` names one host, `api.example.com`. Ingrid can list her environments and read `config.networking` in each entry of `data`. The values shown here belong to the example environment only.